**Should Claude read the renderer source to debug a layout problem in k12-lesson-differentiation?**

No. The Word-path instructions of the k12-lesson-differentiation skill, in Anthropic's anthropics/k12-teacher-skills repository, put this in bold: "Do not open, cat, head, or grep the renderer scripts". The rule covers everything in `scripts/`, including `render_all.sh`. The reason given is that the Word-path instructions already specify the scripts' behavior fully. For how the renderer reads headings, tables, writing space and print-safety, Claude is pointed to the "Word path only" part of `references/differentiation-json.md`, and fixes are made in `differentiation.json`.